Maia, the AI assistant that Matillion built on Claude, started out doing simple auto-documentation and took two years to reach full agentic capabilities. Anthropic's Matillion case study says Maia can now access almost the complete functionality of the Data Productivity Cloud through tool calls, performing operations that challenge even expert data engineers.